System messages inside Claude API `messages` normally cannot come first, must follow a user message or an assistant message ending in server-tool use, and must be last or followed by an `assistant` turn. One kind escapes these rules when it stands alone: the per-message effort message (`content: []` plus `output_config: {effort: ...}`, beta `mid-conversation-output-config-2026-07-01`, on supported models such as Claude Sonnet 5.6). Any position is accepted, though it should be appended after previously sent content and left in place. The exemption ends when it neighbors a system message that has content, and then the pair must comply.